**`set_model()`, `setModel()` and `applyFlagSettings()` during auto mode**

`set_model()`, `setModel()` and `applyFlagSettings()` can each change the model of a running Claude Agent SDK session. If the session is in auto mode (`auto`, where a classifier model allows or blocks actions before they run) and one of these calls selects a model that auto mode doesn't support, the session's permission mode changes to `default`. This fallback after any of the three calls requires Claude Code v2.1.299 or later.